**I'm sketching a database table for our Claude Code dashboard before I write any code. Which columns will each usage record give me?**

Each element of the `data` array returned by the beta endpoint `GET /v1/organizations/usage_report/claude_code` (Get Claude Code Usage Report) carries nine fields plus an optional tenth:

- `actor`: the user or API key that did the work
- `core_metrics`: commits, lines of code, sessions and pull requests
- `customer_type`: `"api"` or `"subscription"`
- `date`: the UTC day covered
- `is_remote`: whether the usage came from remote sessions
- `model_breakdown`: tokens and estimated cost per model
- `organization_id`
- `terminal_type`
- `tool_actions`: accepted and rejected proposals per tool type
- `subscription_type`: optional, `"enterprise"`, `"team"` or `null`

Make the `subscription_type` column nullable. Since `model_breakdown` is an array and `tool_actions` is a map, both fit better in child tables than in single columns.